**How many words is "1M tokens" for Claude, roughly? I keep finding two different numbers.**

Both numbers can be right, because the conversion depends on the tokenizer, the component that splits text into tokens. On the current Claude tokenizer, introduced with Claude Opus 4.7, 1M tokens is roughly 555k words, or about 2.5M Unicode characters. Models that came before Claude Opus 4.7, including Claude Opus 4.6, fit about 750k words in 1M tokens.

Two models that both list a 1M context window can therefore hold different amounts of text. A 600k-word archive comes in under the estimate for Claude Opus 4.6 but over the estimate for a model on the current tokenizer. These figures are approximations, so leave some margin when your input is close to the limit.